**Two ways a long Claude Fable 5.1 session loses momentum, compared**

Long tasks are a strength of Claude Fable 5.1, which needs little coaching on method once the goal is clear. Two different problems can still slow an extended session, and prompt text addresses each.

| | Turn ends early | Summary drops details |
|---|---|---|
| Where it appears | Complex asynchronous workloads | Client-side compaction of a long conversation |
| What is seen | "Next, I'll …" or "Shall I apply this?" as the last line | Constraints, decisions or exact details are missing afterward |
| Remedy | A system prompt nudge to finish the work before ending the turn | A summarization instruction that names what to retain |

The first problem concerns stopping. Without a nudge, Claude Fable 5.1 sometimes narrates a step in place of taking it, or seeks permission that the original request had already given. A person then has to answer "continue" or "go ahead." That rhythm suits pair programming and similar human-in-the-loop work, but it falls short of what the model can do over a long horizon.

The second concerns compaction, the condensing of a long conversation into a summary. Claude Fable 5.1 does well when told explicitly what the summary must keep. Server-side compaction already supplies that direction, so a custom instruction matters to developers whose own code does the compacting.

The recommended client-side instruction lists six things to preserve: problems, options considered, exact requests and constraints, current status, open items, and hard-to-reconstruct details. It accepts extra length for those and asks for concision everywhere else. It also handles the speakers unevenly:

```text
Weight the two voices differently: keep what the user said, asked for, shared, or established carefully and close to their own words
```

The model's own explanations and reasoning may be reduced to their conclusions or outputs, so long as all six items remain intact.